Claude Code is presented on Anthropic's code modernization solution page (claude.com/solutions/code-modernization) as "the agentic modernization tool for enterprise legacy systems." According to Anthropic, it helps leading enterprises modernize legacy codebases, meaning older bodies of software that a business still depends on. The help is described as assistance with scalable migration, carried out while maintaining the integrity of the business logic in that code.